A corporate secretary wants to build her own filter on top of a document review spreadsheet. Before she selects a range, she needs to know which row the data begins on and which column identifies each document.

The tabular-review skill, in the corporate-legal plugin of Anthropic's claude-for-legal repository, fixes the layout of its main grid, the sheet named `Review`, in its Google Sheets output. Row 1 is a merged cell carrying the work-product header. Row 2 holds the column labels. From row 3 onward, each row stands for one document. Column A contains the document's name or link, and when the source documents are in Drive it is hyperlinked to the file. Columns B onward hold one column for each column in the review schema, the set of fields defined for the review. Her labels therefore sit in row 2 and her data starts in row 3.